**First week with Ruby, so be gentle. There's a `report.pdf` next to my script. What do I have to require, and what does the Claude upload call look like?**

Load `pathname` first, then call `client.files.upload`, where `client` is your Anthropic Ruby SDK client:

```ruby
require "pathname"

file = client.files.upload(
  file: Anthropic::FilePart.new(Pathname("report.pdf"), content_type: "application/pdf")
)
```

Reading from the inside out: `Pathname("report.pdf")` marks the name as a location on disk, `Anthropic::FilePart.new` wraps it together with the content type `application/pdf`, and the `file:` argument hands it to the Claude Files API. Don't drop `Pathname`, since a bare string would be uploaded as the file's contents. Afterwards, `file.id` is the value that you reference in a message to Claude. You need SDK 1.64.0 or later, and no beta header.